The operator of a small website lets visitors use a GPL-licensed program through their browsers, with no download offered. He asks whether that counts as handing out copies. The definitions in the GNU General Public License version 3, reproduced in the third-party notices of the GitHub repository anthropics/skills, use two terms.

To "propagate" a work is to do anything with it that, without permission, would make one directly or secondarily liable for infringement under applicable copyright law, except executing it on a computer or modifying a private copy. It includes copying, distribution with or without modification, and making available to the public. To "convey" is narrower: any kind of propagation that enables other parties to make or receive copies.

His case is addressed explicitly: "Mere interaction with a user through a computer network, with no transfer of a copy, is not conveying."